**Whose thinking Claude Sonnet 5.5 reads**

Claude Sonnet 5.5 reads replayed `thinking` blocks from Claude Sonnet 5, Claude Opus 4.8, Claude Haiku 4.5 and earlier models, and also from Claude Haiku 5.5. It does not read blocks from Claude Opus 5, Claude Opus 5.5, or any Claude Fable or Claude Mythos model. When a conversation moves onto Claude Sonnet 5.5 from an Opus 5-series, Fable or Mythos model, the Claude API drops those blocks with the reason `model_binding_mismatch`, and the request returns 200.